Outfit photos go into a Claude-based styling app, and advice comes out. The stylist who reviews eval cases sees only text, so she keeps asking the developer which picture and which season each case used.

In Claude Platform's hill-climbing workflow (`/claude-api hillclimb`, which iterates on an app against a fixed eval), two optional keys on a `results.jsonl` row solve this. `attachments` is a list of `{kind: "image"|"file"|"url", ref, alt?}` objects shown alongside the prompt. `meta` is an arbitrary dict surfaced in the transcript header.

```json
{"prompt_id": "case_03", "rep": 0,
 "attachments": [{"kind": "image", "ref": "baseline/inputs/case_03.png", "alt": "outfit photo"}],
 "meta": {"season": "winter"}}
```

Each `ref` is kept relative to the flow's root directory. The full report viewer renders attachments. The lite report does not, and there the referenced files are opened directly.